Halfway through tidying a thesis repository, a graduate student sees Claude report a strange message from a tool call: something "could not be given to a hook that checks it." She has a Claude Code mod installed whose `tool.call` hook checks actions. This wording comes from Claude Code itself. When it can't copy a value to or from a hook that checks an action, the text returned to Claude can include either of these:

```
could not be given to a hook that checks it
a hook that checks this result could not hand back its answer
```

To learn what happened, she finds the matching line in the transcript or the debug log (`claude --debug`). `call refused` means the action was refused; `result withheld` means the tool's work stands and Claude got a note in place of the result.